**Clearer feedback in Claude Code 2.1.333: five situations**

A group of changes in Claude Code 2.1.333 concerns what the tool tells its user.

*An import leaves out a server.* A developer on WSL (Windows Subsystem for Linux) runs `claude mcp add-from-claude-desktop`. Servers with values that look like Windows paths, or that use unset variables, are skipped and listed by name. The command also states the config file it imports from.

*A command's plugin is unavailable.* When a built-in plugin is off or not running, the message for its command identifies the plugin by the name shown in `/plugin`. When a plugin does answer a command, only the plugin that wrote the answer is named.

*Something happens that VS Code cannot display.* A request for input from an MCP (Model Context Protocol) server that the panel cannot show used to be declined silently, and it now produces a notice. Writing over a file that the editor can't show adds a note to the diff tab and to the permission prompt. A reply from a fallback model is marked with a note in the conversation.

*A cloud session will not open.* In VS Code's Cloud tab, a refused open explains why, and a failed open offers a link to claude.ai. Remote Control sessions are labelled. The list keeps a newly teleported session hidden for as long as its local copy exists.

*The user relies on a screen reader.* Names, headings and announcements were given to the VS Code panel's dialogs, menus, permission cards, session lists, attachments, plugins and agent map.